**Side by side: memory stores on Claude Platform on AWS and on Claude Models on Google Cloud (Anthropic managed)**

Developers comparing these two platforms for Claude Managed Agents will find that memory stores, which let an agent keep information after a session ends, come with nearly matching conditions.

| Point | Claude Platform on AWS | Claude Models on Google Cloud (Anthropic managed) |
| --- | --- | --- |
| Status | Beta | Beta |
| Models | All | All |
| Sessions on self-hosted environments | Can't attach memory stores | Memory stores aren't supported |
| Memory store beta header | `agent-memory-2026-07-22` | `agent-memory-2026-07-22` |
| That header sent with `managed-agents-2026-04-01` | 400 error | 400 error |

Two practical conclusions follow from the table. Switching from one of these platforms to the other won't give a self-hosted session access to a memory store, because both exclude that case. And header logic written for one suits the other, as well as the Claude API: a memory store call carries `agent-memory-2026-07-22` without `managed-agents-2026-04-01` beside it, or it is rejected.

Data handling belongs in the comparison as well. Memory stores are not eligible for HIPAA, and neither is any other Managed Agents sub-feature. The terms name `/v1/agents`, `/v1/sessions` and `/v1/environments` as the applicable endpoints, which are also not eligible for zero data retention (ZDR), with self-hosted Managed Agents under Legacy ZDR as the exception. That ZDR exception is a different matter from memory store support: sessions on self-hosted environments still lack memory stores on both platforms above.